# Memory, dreaming and self-hosted sandboxes in the Anthropic TypeScript SDK

Support for memory in Claude Managed Agents (CMA) reached the Anthropic TypeScript SDK in several steps between April and August 2026. Three related features were involved: memory itself, dreaming, and self-hosted sandboxes.

Memory came first. Version 0.91.0, released on 2026-04-23, added CMA Memory as a public beta. A dated beta header, `agent-memory-2026-07-22`, followed in version 0.110.0. That release was published on 2026-07-02, so the date inside the header name is not the date of the SDK release that introduced it.

Dreaming arrived about a week later, in version 0.111.0 on 2026-07-10. A dream is connected to memory through its input, which is a memory store. Version 0.117.0 (2026-08-13) added `output_behavior` to dream creation. This setting chooses between two results: creating a new memory store, or updating the input store in place.

Self-hosted sandboxes began on a separate track. Version 0.97.0 (2026-05-19) added client support for them in Claude Managed Agents, together with sandbox helpers. The two tracks met in version 0.120.0 (2026-08-19), which added self-hosted sandbox memory. The same release added web search config for Managed Agents.

The order matters when a TypeScript project picks its SDK version. A project on 0.97.0 already had both the Memory public beta and self-hosted sandboxes, but self-hosted sandbox memory did not appear until 0.120.0. Likewise, versions 0.111.0 through 0.116.0 supported dreaming but came before `output_behavior`.